A studio runs its multiplayer game backend on Google Cloud and wants to generate quest dialogue with Claude there. The backend is written in Rust, and the lead developer assumes she must write her own connector for the cloud provider.

The Anthropic Rust SDK (in beta) already has a client for each cloud platform, switched on by a Cargo feature, an optional part of the crate enabled by name. There are five such features: `bedrock` for Amazon Bedrock, `aws` for Claude Platform on AWS, `vertex` for Google-managed Claude models on Google Cloud, `google-cloud` for Anthropic-managed ones, and `foundry` for Microsoft Foundry.

Her project uses the Google-managed offering, so she runs `cargo add anthropic --features vertex` and imports the module from `anthropic::platforms`:

```rust
use anthropic::platforms::vertex;

#[tokio::main]
async fn main() -> anthropic::Result<()> {
    let client = vertex::ClientBuilder::from_env()
        .region("global")
        .project("my-project")
        .build()?;
    Ok(())
}
```